**Seconds saved, answers unknown**

To declare a latency change on the Claude API a win, a team needs proof of two things on its own workload: the wait fell and quality held. A stopwatch on a single request supplies evidence for the first and none for the second. If a per-call setting made one request return sooner, the answers may or may not be as good as before. The missing evidence comes from the eval, the project's quality test, which every change has to meet, including one that was timed on only one request.